**Rollout memo: Claude Projects for our engineering organization**

*What we are enabling.* Projects are a public beta feature available on Team and Enterprise plans, as well as Pro, Max, and Ultra. In a project, you give Claude related tasks in a single conversation, and it starts a thread per task. The role Claude takes there is called the project coordinator.

*What the Owner does.* Enabling Projects is a job for an organization Owner. Since some organizations can't use Projects, the Owner begins by checking the organization and seat requirements. Three settings follow in a fixed sequence: **Cloud sessions** on the Claude Code page of **Organization settings** comes first, **Chat and Cowork unified** on the Capabilities page comes second, and **Project coordinator** on the Projects page comes last. On a Team plan, **Project coordinator** can be on by default, so the third step may already be done. The same setting can be turned off.

*What members should know about running several projects.* Each project has two settings, both in the General section of **Project settings**, that define how it relates to your other projects.

- Messaging is enabled from the start. **Let this project and other projects message each other** is on by default and controls both sending to and receiving from your other projects.
- Access is not. **Let Claude access this project from elsewhere** is off by default, unless you allowed access in Claude Duet. Turning it on lets Claude in your other projects read this one and manage its threads.